A rollback of Claude Code's self-hosted Agent Proxy relies on the record you made before the update. Check that record against the proxy's machine as it is now. Then restore these together: the recorded version, the unit (the proxy's systemd service file), settings, request hook, and file owners and modes. On a VM, keep the Agent Proxy key, `interception-ca.pem`, and `tls.key` owned by the proxy's account at mode 600.